A git hook at a hiking-trail app company is meant to ask a release-notes agent for a short summary. The developer copied the chat command that she uses by hand, but the hook runs in the background with no keyboard or screen attached.

Her command, `ant beta:sessions connect`, needs an interactive terminal. For a Claude Managed Agents session driven without one, the `ant` CLI splits the exchange into two commands:

- `ant beta:sessions:events send` sends the message to the session.
- `ant beta:sessions:events list` reads the reply from the session's past events.

The hook calls the first with her question and the second to collect the answer. Her agent lives on a self-hosted Claude Managed Agents server, so both commands also need `ANTHROPIC_BASE_URL` and `ANTHROPIC_API_KEY` set for that server. Otherwise `ant` calls the hosted service.